**Q: Checking my understanding of the Claude Workspaces API: fetching, updating and removing one service account member all share a single path, with just the method changing?**

Yes. A single service account workspace member lives at one path, identified by `{workspace_id}` and `{service_account_id}`:

```
GET    /v1/organizations/workspaces/{workspace_id}/service_accounts/{service_account_id}
POST   /v1/organizations/workspaces/{workspace_id}/service_accounts/{service_account_id}
DELETE /v1/organizations/workspaces/{workspace_id}/service_accounts/{service_account_id}
```

`GET` retrieves the service account member, `POST` updates it, and `DELETE` deletes it. Authentication is the same for all three: they require an OAuth access token with the `org:admin` scope. Admin API keys are not accepted, even for the `GET` request that only retrieves the member.